Kwame is designing two Zoom services for his startup. One automates tasks on the company's own account, and the other lets each customer connect their own Zoom login. He asks whether both should keep their credentials in the same place.

The zoom-oauth skill in the partner-built Zoom plugin (anthropics/knowledge-work-plugins) recommends different storage for each flow. Server-to-Server (S2S) OAuth, which suits his internal automation, uses a single token for the entire account, and the skill pairs it with Redis, an ephemeral store. User OAuth, which suits the customer-facing service, produces a separate token for each user, and those per-user tokens belong in a persistent database such as MySQL.

Each pattern has a production example in the skill: `examples/s2s-oauth-redis.md` shows Redis caching for S2S OAuth, and `examples/user-oauth-mysql.md` shows User OAuth with MySQL and encryption.